Henrik's proposal for the Model Context Protocol (MCP) passed its vote, and he told his team it will ship in the next specification. A colleague disagrees and says nothing counts until the SDKs have implemented it.

Both are mistaken. For a SEP, MCP's form of reviewed proposal, the status that matters for shipping is Final. A SEP becomes Final when its sponsor has verified all required artifacts, including the specification changes, the reference implementation, and any required conformance tests. SDK implementations are not needed for Final status.

Getting into a specification release takes two things by the soft freeze date, which falls 2.5 months before the release: the SEP must be Final, and its pull request must be merged. Henrik's job now is to finish those artifacts early enough for his sponsor to verify them and for the merge to happen before that date.